A freelance photographer named Joel has almost no marketing budget. Before trying a search visibility tool in Claude, he wants to know what he must sign up for and which activities might be limited.

For Rampify, a plugin in the Claude marketplace, the requirement is a Rampify account with a site added. The account is free to start, so Joel can begin without paying. Some data is metered: keyword volumes and other data that Rampify buys use data credits. He gets 200 credits free to start, and paid plans include a monthly allowance. In practice, Joel creates the account, adds his portfolio site, and keeps in mind that researching keyword volumes draws on his 200 starting credits. If he later wants credits every month, that allowance comes with Rampify's paid plans.